**A Claude Code plugin that is absent with no error**

Your plugin lives in a skills directory, for example `~/.claude/skills/my-tool/`, yet it isn't in the output of this shell command:

```bash
claude plugin list
```

No error is printed there, and `/plugin` in the Claude Code session reports none either. With those symptoms, find out whether your administrator has blocked skills-directory plugins through managed settings. Claude Code loads such plugins at session start only when that block isn't in place.